**Switching models in the middle of a turn in Claude Code**

Headless and SDK sessions of Claude Code used to hold a requested model change until the following turn. The July 17, 2026 release, version 2.1.212, removed that wait: the new model took over at the very next model round-trip, even though the current turn was still in progress. The control request that triggers the switch is `set_model`.